**A bookmark that comes and goes**

Sofia's server reports order updates from a shop. For one kind of update it hands out a resume bookmark on some deliveries and nothing on others. A client developer complains that he must re-decide on every message whether to save it.

His complaint matches a recommendation in the Model Context Protocol (MCP) Events extension (SEP-3415, created 2026-10-05, status Final). The bookmark is the cursor, an opaque position in the event stream, and servers SHOULD be consistent about it. An event type that ever returns a non-null cursor SHOULD always do so, and one that returns `null` SHOULD always return `null`. Clients can then branch once at subscribe time and not on every delivery.

Sofia should decide separately for each event type whether it supports replay. Different event types on her server can differ, since replay is optional per type.